Managed settings in Claude Code are deployed by the platform team through mobile device management (MDM) or the admin console. An engineer's own settings files, project files, and `--settings` values can't override a value set there, although how the settings are delivered also matters. Lists behave differently from single values: Claude Code normally adds entries from an engineer's own settings to a managed list. Separate keys have to be set to stop those entries from widening the managed permission rules, network domains, readable paths, and MCP server list.